**Q: What is Nooks, and can I use it with Claude?**

You can. Nooks has a plugin listing in the Claude marketplace, at claude.com/marketplace/plugins/nooks, and that page is where it can be added to Claude. As for what Nooks is, the listing calls it "the Revenue Agent Platform where human sellers and AI agents work together to drive pipeline and win more deals." By that description it is a sales product in which people who sell and AI agents share the work, with the stated aims of generating pipeline and closing more deals. The wording is the listing's own account of the product.